Orchestration patterns and endpoint path names live in different places in the rest-api skill of the partner-built Zoom plugin for Claude. A developer who wants orchestration patterns turns to the skill's `examples/` directory but should not treat it as canonical for path names. For discovering which endpoints Zoom's Cobrowse SDK offers and taking inventory of them, the file to use is the Zoom Cobrowse SDK API reference, `cobrowse-sdk-api.md`.